Someone editing a Word memo, an Excel workbook, a PowerPoint deck or an Outlook inbox can get Claude's help without leaving that app. Claude works directly on the open file or space, for instance refining a paragraph or debugging a formula in place. The product that provides this is Claude for Microsoft 365, delivered as an add-in inside those four applications.